**Q: People on my team say that any change to a request's configuration throws away the Claude prompt cache. Is that the whole story?**

It is too broad. Claude API prompt caching matches on the prompt's prefix, so top-level edits are costly, but four common changes have a form that goes into `messages[]`, after the cached prefix:

- Adding or removing tools: `tool_addition` / `tool_removal` blocks, behind `mid-conversation-tool-changes-2026-07-01` or `inline-tools-2026-09-15`.
- New system instructions: a `"role": "system"` message, with no beta header.
- One-turn reminders: a system message with `clear_at: "next_user_message"`, behind `mid-conversation-system-clear-at-2026-08-21`.
- A different `effort`: a system message carrying `output_config`, behind `mid-conversation-output-config-2026-07-01`.

These four are gated separately, each with its own list of models. Claude Opus 4.8, for instance, supports the first three but not the `effort` form. Switching models has no such form.